Decoding the Entra-issued token is the second troubleshooting step, after reading the deny reason in the Claude Console, when an Azure Kubernetes Service (AKS) pod cannot exchange its token for Claude API access through Workload Identity Federation. Compare the decoded claims against the four most common Azure-side causes:

- `iss` is not identical to the registered `issuer_url`.
- The token's lifetime exceeds the issuer's `max_jwt_lifetime_seconds`.
- `aud` is not identical to the federation rule's `audience`.
- The rule matches on a claim that the token does not carry.